**Where's the Anthropic org ID hiding? I only ever log in to claude.ai and need it for an AWS KMS key policy.**

In claude.ai, go to **Organization settings** and open the **Organization and access** page. The ID is shown there for you to copy.

People who work in the Claude Console can get it from the Organization page instead, at https://platform.claude.com/settings/organization.

Either location gives you the value for a customer-managed encryption key (CMEK) policy in AWS KMS, where it fills the `<ORGANIZATION_UUID>` placeholder. The policy wants the UUID without the `org_` prefix, so drop that prefix before you paste the ID or pass it to the person creating the key.